**Decision guide: resource or tool for an MCP server?**

Model Context Protocol (MCP) servers can deliver data through a tool, which Claude calls, or through a resource, which is data named by a URI and read instead of called. With a resource, the host application looks through what is available and picks what goes into context. The guidance below follows `resources-and-prompts.md`, a reference file of the `build-mcp-server` skill in the `mcp-server-dev` plugin (anthropics/claude-plugins-official).

**Start from the default.** The reference holds that tools alone are enough for most servers. Resources and prompts are meant for integrations whose shape doesn't match "Claude calls a function."

**Choose a tool if any of these is true:**
- The operation has side effects.
- The result depends on parameters that Claude chooses.
- Claude, and not the host UI, should decide when the data is pulled in.

**Choose a resource if any of these describes the data:**
- It is large reference material, such as docs, schemas or configs, that Claude should be able to browse.
- It changes independently of the conversation, as log files and live data do.
- "Claude decides to fetch" is the wrong mental model for it.

**Add a subscription when the content keeps changing.** A resource can tell the client that it has changed. The server declares `subscribe: true` in its capabilities and then emits `notifications/resources/updated`, which leads the host to read the resource again. The reference lists log tails, live dashboards and watched files as cases where this is useful.